**Several signature lines on an Access Transparency checkpoint. How do I match one to a key, and when do I bail out?**

Look among the lines named for your origin, the log's fixed identifier. Decode each, and pick the one whose first 4 bytes equal the key's `key_hash`. The bytes after those 4 are what you verify with that key's `public_key`.

A newly fetched checkpoint of the transparency log (beta) is rejected when:

* a required key is not in the verifier key set,
* a required key has no signature line, or its signature does not verify, or
* no key is required at all, for example because you support none of the algorithms.

Required keys come from Anthropic's Published key fingerprints table, by fetch date.